Ten areas of work are split evenly between two commerce agents on Claude. Store operators are served in marketing campaigns, pricing and promotions, catalog and listings, inventory and operations, and performance insights. Customers are served in memory and personalization, customer care, planning toward a goal, purchase research, and search and discovery, each loaded on demand. These are the skills of the open-source Claude for commerce blueprint: the operator-side five belong to its merchant agent, and the customer-side five belong to its shopping agent.